Reading transcripts and filings, updating models to match, and flagging thesis-relevant changes form one workflow that Anthropic has packaged as an agent template for financial services firms. That template is Earnings reviewer. It is listed with research and client coverage, one of the two groups into which Anthropic sorts its ten pre-built agent reference architectures for Claude; the other group is finance and operations.